**Which permission reads the Activity Feed, and does it include linked organizations?**

*I only want the event stream from the Claude Compliance API. I assumed I would have to poll each of our linked organizations with its own key and merge the results. Is that right?*

That merging can be avoided. The scope you want is `read:compliance_activities`, which grants read access to the Activity Feed. How many organizations' events come back depends on what the Compliance Access Key covers.

When a key with this scope covers the Claude Enterprise parent organization, it reads events for the parent itself and for all linked organizations, meaning the workload organizations beneath that parent. One such key sees the whole tenant's feed. A key created for a single organization stays limited to that organization.